An employment attorney has ten minutes between meetings and a long list of tasks for a new overseas office. Only three have changed, and he has no wish to be quizzed about every line.

The `expansion-update` skill in the employment-legal plugin of Anthropic's claude-for-legal repository avoids that. It tells Claude to ask for updates to the project's tracker file in a single prompt, not item by item:

> Which items have moved since we last looked? Tell me what's changed (e.g., "EOR decision made — going with Deel", "outside counsel engaged — call scheduled for Thursday", "PE analysis still open, waiting on tax"). You can also add new items or change due dates.

He can answer with one reply covering everything that moved. The same reply may add new items or shift due dates, and Claude then applies those updates to the tracker.